**Why is there no "reviewed" status in my attestation events?**

*Hi! A colleague marked an information-only control as Reviewed on the Security posture page, but the Compliance API Activity Feed event says `completed`. Bug? And what other values should I expect?*

That is expected: on an information-only control, Reviewed is recorded as `completed`. In an `org_security_control_attestation_updated` activity, `status` holds the attestation's value, and three values are documented: `completed` for Completed, `accepted_risk` for Accepted risk, and `control_failed` for attested as Failed. When the attestation was cleared, `status` is absent. The companion field `previous_status` gives the value before the change, drawn from the same three. It is absent when `action` is `attested`, the action used when an attestation is recorded for a control that had none.